Anthropic is the OpenID provider for signing in with Claude, the beta feature that lets an application accept Claude accounts as a login. The feature is built on Claude Platform OAuth. Each individual sign-in runs as an OpenID Connect (OIDC) authorization code flow with Proof Key for Code Exchange (PKCE), in which the application exchanges a returned code for an ID token.